Memory stores in Claude Managed Agents attach when a session is created, not afterwards, according to the AGENTS.md of the "Ship Your First Managed Agent" workshop in Anthropic's anthropics/cwc-workshops repository. In that workshop, memory is Part 3, and the memory resources are added in the `start_session()` function of `agent.py`.